**Asking Claude to pick something up later in the same task**

Priya, an office manager, is sorting vendor contracts with Claude in Cowork and has to phone Dana this afternoon. She usually sticks a note on her monitor and then forgets which contract the call was about.

Her company deploys Claude Desktop with its own model provider, so she can ask Claude for a reminder right where she is working. In a Cowork task, or in a thread of a Cowork project, she types something like "Remind me at 3 PM to call Dana." At 3 PM, Claude continues in that same conversation. She can ask it to check on something later in the same way. Claude can also set a reminder for itself in the conversation, for example to look again at whether a download has finished.